**Hybrid search in one server-side aggregation**

Semantic and keyword results can be merged by MongoDB itself, on version 8.0 or later, so a Claude Managed Agent's tool needs only one aggregation. The `$rankFusion` stage takes two branches under `input.pipelines`: "vector", which runs `$vectorSearch`, and "lexical", which runs `$search` plus `$limit`. It fuses their rankings by reciprocal rank. For `k` final results, the branches are sized in Python like this, and a `{"$limit": k}` stage follows the fusion:

```python
candidates = max(50, k * 10)   # numCandidates for the vector branch
per_branch = max(k * 4, 20)    # results taken from each branch
```

The Claude Cookbook's MongoDB Atlas recipe packages this as `build_rank_fusion_pipeline`.